It is easy to assume that a credential type named `bearer` needs only the raw key. In the Claude Tag API, a beta for Claude Enterprise organizations only, you supply the scheme yourself. If the service that Claude calls from Slack expects `Authorization: Bearer <secret>`, the word `Bearer` must be part of what you store on the Claude Tag Bundle credential. In Python, the header entry looks like this:

```python
{"name": "Authorization", "value": f"Bearer {secret}"}
```

The field that has to carry the whole header text, scheme included, is each header's `value`.